A freelance copywriter's landing page draft for a bookkeeping service opens with the company's history and puts the signup request in the second line. His client says it feels out of order but cannot explain why.

The campaign-plan skill in Anthropic's marketing plugin, from the knowledge-work-plugins repository, supplies an order. Its message hierarchy follows four questions from the reader's point of view:

1. "Why should I care?" addresses the pain point or opportunity.
2. "What is the solution?" positions the offering.
3. "Why you?" differentiates it from alternatives.
4. "What should I do?" is the call to action.

Measured against that sequence, his draft skips the first question and asks the fourth too early. A reordered page would begin with the reader's bookkeeping problem, present the service, set it apart from the alternatives and end with the signup request.